At a logistics software company, Erik blocked mail deletion in the Claude add-in's file and confirmed the edit on every address. In his test, Claude still deleted the email. His team also runs a bootstrap endpoint that hands the add-in its own list of switched-off features.

That second list explains the result. In Claude for Outlook, `disabled_features` names the features that an administrator has turned off. When a bootstrap endpoint or the organization's own Microsoft Entra claims also return `disabled_features`, that list replaces the one in the manifest. The manifest's `mail.delete` entry therefore has no effect unless the returned list includes it.

Erik adds `mail.delete` to the list his endpoint returns, and he would do the same for a list delivered through Entra claims. He then asks Claude to delete a test email and expects the reply that an administrator has turned off deleting.